RM29/month is the add-on price for connecting Claude to a company's books through the Taokeh connector, and the 14-day free trial includes that connector. Having an account with Taokeh (taokeh.my), the accounting software for Malaysian small businesses, is a requirement for using it. These terms appear on Taokeh's listing in the Claude marketplace.